**Is the Design plugin in Cowork just for handing specs to developers?**

No, dev handoff is one of six areas it covers. The Design plugin for Claude Cowork is built to speed up design workflows across the whole span from exploration to pixel-perfect specs. It handles critique, design system management, UX writing, accessibility audits, research synthesis and dev handoff. Among its skills are /design-handoff, for developer handoff specs, and /research-synthesis, for turning user research into themes, insights and recommendations. One condition applies: if your admin manages plugins, the Design plugin may not be available to you yet.